`anthropic::StreamError::Event` is what a program built on the Claude API Rust SDK receives when an API error happens partway through a stream. The SDK makes no second attempt at that point, because it does not retry a stream that has started. In the loop below, `?` hands the error to the calling function, and any decision to send the request again belongs to the application.

```rust
while let Some(event) = stream.try_next().await? {
    if let Some(text) = event.text_delta() {
        print!("{text}");
    }
}
```